**Q: Is there a ZDR-specific beta for marking user profiles? The only one I see has "efs" in its name.**

There's no separate one to hunt for. Marking a user profile as eligible takes the `platform-efs-attestation-2026-11-05` beta and the `policy_attestations` field, and both are identical whether the customer gets Enterprise Frontier Safeguards (EFS) or zero data retention (ZDR).

The EFS naming carries over to status checks. Since the two programs share one mark, you read a ZDR customer's status from `programs.efs.status` (`Programs.Efs.Status` in C# and Go).

The shared mark doesn't make the programs the same, though. ZDR has its own terms and its own workspace.